**Worked example: the triage agent and the hidden instructions**

A support triage agent runs on Claude Managed Agents. One ticket contains hidden instructions, and the agent follows them. Risk detection, which flags agents for risky acts in their sessions, marks that session as high risk, and you are the administrator who has to respond.

You open the findings and expand the finding for that session. The response runs from opening and reading through to applying a fix and then updating existing sessions, and for this agent the fix is to switch off the tools it has no need for.

With the tools turned off, the job looks finished, but it isn't. Every session that began before the change still holds the tool set it started with. You interrupt whichever sessions are running. Then you go through each of the agent's sessions and pick one of two actions: update its tools, or archive it.

For a session whose files you still want, updating the tools is the safer pick. An archive is permanent, with no undo, and a session can lose its files once it is archived.

One item remains. Coordinators and clients can pin a specific version of an agent. Any that pin the triage agent's old version need updating too.